Ten minutes after a film production company's admin tool logged an editor out of Claude on all devices, she was back in. The developer had assumed that the action locked her out.

The Claude Admin API's beta sign-out endpoint, `POST /v1/organizations/users/{user_id}/sign_out`, ends sessions but does not block access. A Claude Enterprise (claude.ai) member who is signed out keeps their seat and role and can sign in again right away.

Keeping someone out takes one of two other steps. The first is removal with `DELETE /v1/organizations/users/{user_id}`. The second, if the organization requires single sign-on, is disabling the account in the identity provider, which stops new sign-ins but leaves the person in the member list. Where the identity provider manages membership, removal is possible only there.